# Specification: An Outbox for Mid-Conversation Updates

**Purpose.** A coding agent on Claude Fable 5.2 (Claude API) learns things while a conversation is running. Preserved thinking invalidates `thinking` blocks that follow any edit to earlier content, so updates wait in an outbox and are appended at the tail of the transcript.

**Instruction changes.** These are sent as a `role: "system"` message, and the top-level `system` prompt is left as it was. The appended message is as strong as a re-rendered prompt, because it carries system-prompt authority, and it joins the record that later thinking blocks are checked against. On this model a plain one needs no beta, while `clear_at` and tool-change blocks do.

**Session facts.** The full set is announced once, in the first user turn or in a system message right after it. The outbox then emits only deltas that state the new and old value.

**File content.** A file the user expects Claude to follow may be sent in a user message. Stored memory, files editable by other people, and anything else the user wouldn't expect Claude to trust are delivered only as a `tool_result`.

**Tool changes.** A system message holding a `tool_addition` or `tool_removal` block (beta `mid-conversation-tool-changes-2026-07-01`) must come after a user message. The `tool_result` turn qualifies. When the transcript ends with a paused assistant turn whose last item is a server-tool result, a text-only system message is accepted, but a tool change returns a 400. The agent resumes that turn and flushes afterwards.

```python
def can_send_tool_change(messages):
    return messages[-1]["role"] == "user"

def announce_cwd(messages, new, old):
    messages.append({
        "role": "system",
        "content": f"Primary working directory: {new} (was {old})",
    })
```

The first helper holds tool changes back until a user message is last. The second appends a text-only delta.